The developer of a real estate listing generator is filling in an Okta authorization server form so that his backend can call the Claude API. At the audience field, he considers typing his own company's API address, out of habit.

For Workload Identity Federation (WIF), in which Anthropic accepts an Okta-signed JWT in exchange for a short-lived access token, the audience is not a free choice. Set the audience on the Okta custom authorization server to exactly:

```
https://api.anthropic.com
```

Access tokens issued by that server then carry this value in their `aud` claim. Anthropic validates `aud` against this fixed value, so the listing company's own address is not the right entry. The same string appears on the Anthropic side, where a federation rule's `match` object can hold `"audience": "https://api.anthropic.com"`.